A test engineer named Oksana is tired of clicking through her company's OpenUI5 app by hand after every large change. With an upgrade coming, she asks whether testing in the browser can be automated too. If the team upgrades with UI5 Modernization, a claude.com marketplace plugin for modernizing SAPUI5 and OpenUI5 applications, there is a route: the plugin optionally integrates Chrome DevTools MCP for automated browser testing.

The integration is optional, so Oksana's team can decide whether to use it. The requirements that the listing states are a UI5 project with `ui5.yaml` and a clean git working directory. For verification generally, the plugin supports three modes: full autonomous, half autonomous, and manual. The first two include build/test, while manual is summary-only for external verification.